**Doesn't `new Anthropic()` have a method for talking to MCP servers?**

*I searched the Anthropic client for `listTools` and found nothing. I thought the TypeScript SDK's MCP support included the connection.*

The connection belongs to a different package. The Anthropic TypeScript SDK's beta MCP (Model Context Protocol) helpers convert data that you fetch with a `Client` from `@modelcontextprotocol/sdk`. Create a transport, create the client, and connect the two:

```typescript
import { Client } from "@modelcontextprotocol/sdk/client/index.js";
import { StdioClientTransport } from "@modelcontextprotocol/sdk/client/stdio.js";

const transport = new StdioClientTransport({ command: "mcp-server", args: [] });
const mcpClient = new Client({ name: "my-client", version: "1.0.0" });
await mcpClient.connect(transport);
```

That `mcpClient` is the object with `listTools()`, along with `getPrompt()` and `readResource()`. Their return values are what you hand to helpers such as `mcpTools`, `mcpMessages` and `mcpResourceToContent` from `@anthropic-ai/sdk/helpers/beta/mcp`.